"Where did this number come from?" is the question a bakery owner asks whenever an assistant hands her a finished cost total. She wants ingredients on one page, recipes on another, and math she can inspect.

Claude Sheets, the spreadsheet built into Claude (in beta on Pro, Max, Ultra, Team, and Enterprise plans), fits this need. Claude can add tabs and write formulas that work across them, so a recipe tab can draw on prices in an ingredients tab. It can also apply formatting and conditional formatting, which colors cells by a rule, and add dropdowns, checkboxes, and charts.

Two behaviors let her verify the work. Formulas stay in the cells, so she can see and check how each number was calculated. Each edit Claude makes is also outlined as it lands, showing her what changed.